# Memo to a budget owner: what a refused Claude request costs to retry

**Subject:** fallback credit (beta, header `fallback-credit-2026-07-01`) on Claude Platform

Sending a refused request to a second model can mean paying to cache the same conversation twice. Fallback credit removes that double charge. The refusal can carry a credit token, and a retry that sends the token is billed at cache read prices. Those prices vary from model to model, so a forecast cannot rest on one figure.

Most retries redeem the token on the first try. The extra steps below matter only when the API rejects a retry with a 400 error.

| Order | Retry | Token sent | Billing |
|---|---|---|---|
| 1 | Continue the partial response | Yes | Cache read prices if redeemed |
| 2 | Resend the original request | Yes | Cache read prices if redeemed |
| 3 | Resend the original request | No | Normal price, credit given up |

Step 3 does not always happen. If server tools have already run, which shows as a `server_tool_use` or `mcp_tool_use` block in the refused response, a retry without the token would run them again. The application therefore stops after the token-bearing retries. A 400 on the last of them comes back to our code, and we can display the cost or ask the user before repeating the tools.

**Models listed for the beta:** claude-opus-5, claude-opus-5-5, claude-opus-5-6, claude-sonnet-5-5, claude-sonnet-5-6, claude-fable-5, claude-fable-5-1, claude-fable-5-2, claude-mythos-5-1 and claude-mythos-5-2.

**Platforms, all in beta:** the Claude API, Claude Platform on AWS, Amazon Bedrock (bedrock-runtime included), Microsoft Foundry, and Claude Models on Google Cloud in its Anthropic managed and Google managed forms. Amazon Bedrock and the Google managed offering have no workspaces, so there the token is tied to the caller identity.